**Decision record: shortening a Claude travel-planning agent's run**

**Context.** The agent makes several Claude API calls and runs fare and hotel searches before presenting an itinerary. We used `/claude-api latency-optimize` with *No extra cost* (total cost per task at or below today's) and *Allow a quality drop*.

**Metric.** We chose time to last token (TTLT). It spans every model call and every tool run until the task is finished, so the time spent in the searches counts.

**Candidates.** Concurrent subagents cost money, but a paid lever may be tested under *No extra cost* when paired with savings that could return the total to today's level or lower, such as a smaller model or fewer output tokens. We tried only the most promising pairing, inside the approved testing budget.

| Setup | TTLT | Cost per task, today = 100 | Eval score |
|---|---|---|---|
| Today | 41 s | 100 | 88 |
| Subagents with fewer output tokens | 29 s | 112 | 88 |
| Lower effort | 33 s | 90 | 84 |

**Subagent pairing: does not qualify.** A pairing counts only if its measured total stays within the cost limit and quality holds. Quality held, but 112 is over the limit. The lever is described with its price for future reference.

**Lower effort: ours to decide.** Because we allowed a quality drop, this faster, lower-scoring change stayed in the report, with its score and time beside today's. The developer picks what to apply, and we applied it.